Some Claude API savings come from changing what a request carries or where it goes: shorter history, an edited `system` value, a different `tools` list, another model. Once a lever like that reaches the shortlist of a cost review, two questions need answers before the code change is proposed. Does the model in use run the preserved thinking check, and what does a failed check do on that model? The answers are given per model on Anthropic's Preserved thinking page, so fetch it first.